The "Confirm Event/State Handling" step of the Zoom plugin's Meeting SDK Electron runbook, in Anthropic's knowledge-work-plugins repository, has three items. Meeting and session state changes should be correlated with participant identity and role. Reconnect and waiting-room transitions should be handled explicitly. Callback, promise and event handlers should be kept idempotent, meaning that running one again has no additional effect, so that duplicate actions are avoided.